The "Pro, Max, and Ultra plans" collection in the Claude Help Center addresses three subjects. One is comparing the paid plans with each other. Another is managing a subscription, and the third is understanding usage limits. Its articles on these subjects concern Claude's Pro, Max, and Ultra plans, the three that the title names.